Moving a Claude API application from Claude Opus 4.7 to Claude Haiku 5.5 involves a system prompt edit as well as a model change, because the text on children's doses has to be swapped. The same holds for a move to Claude Sonnet 5.6, Claude Sonnet 4.6 or Claude Haiku 4.5. No swap is needed among Claude Fable 5.1, Claude Fable 5, Claude Opus 5.5, Claude Opus 5, Claude Opus 4.8, Claude Opus 4.7, Claude Opus 4.6, Claude Sonnet 5.5 and Claude Sonnet 5, which all use one identical `<medical_guidance>` section, their shared medication dosing block.